**Browser pane or Claude in Chrome extension**

The Browser pane in Claude Desktop's Code tab runs on a browser profile that is separate from your personal browser. That makes it a fit for building and testing your app and for visiting sites that don't need your identity. The Claude in Chrome extension works differently: it shares your browser's login state. Use the extension instead of the pane when you want Claude to act as you in your logged-in sessions.